**Q: I made a new export and deleted the chats that were missing files in Claude Desktop on 3P. How do I finish, will my slide decks return, and is my other work safe?**

Import the new export file on the new device and click **Import as my own**. The deleted chats and tasks come back with their files.

Designs and slide decks come along when both devices run Claude Desktop 18.19841.0 or later. You get the ones that are in that file, as they were on the old device when you exported, so changes made on the new device don't return.

Deleting just the incomplete sessions and reimporting leaves your other sessions, your projects, and your scheduled tasks in place.